A sales analyst left the company months ago, and an add-on she built for herself is still listed under the organization. The operations lead wants it removed and is unsure whether something owned by a former colleague can be removed at all.

It can. Delete Plugin, in the beta organization Plugins API on the Claude platform, works on a Plugin that belongs to the organization or to a member, and that includes a member who has since left:

```
DELETE /v1/organizations/plugins/{plugin_id}
```

The deletion is permanent and removes the Plugin along with every version it holds. The result is exactly what happens when an administrator deletes the Plugin in claude.ai. If the operations lead wants a copy of any version first, `GET /v1/organizations/plugins/{plugin_id}/versions/{version}/content` downloads that version's `.zip` archive.